An IT administrator supporting a legal department is updating the backup plan. One lawyer has started tracking employee leaves and investigations with a plugin, and the administrator needs to know where those records live and whether an upgrade will wipe them.

The Employment Counsel Plugin (`employment-legal`), from Anthropic's anthropics/claude-for-legal repository, writes its leave register, investigation logs and expansion trackers to one directory:

```
~/.claude/plugins/config/claude-for-legal/employment-legal/
```

This path is version-independent, meaning it does not change with the plugin's version, and it survives plugin updates. An upgrade leaves the records in place.

The plugin's README also attaches a warning. These files contain privileged and sensitive personnel information, so the directory should be backed up and access-controlled. The administrator's job is to add that directory to the backup schedule and restrict who can open it.